**Worked example: one deploy and one release note from a single session**

Priya runs a release agent on Claude Managed Agents (beta, header `managed-agents-2026-04-01`). The agent uses `claude-opus-5-6` and has one custom tool, `deploy`, which her own Python SDK client executes. Her session has async tools turned on, so she can message the agent while a tool call is still open.

The client asks for "Deploy main to staging." and then works in three moves. An `agent.custom_tool_use` event for `deploy` arrives, and the client launches the tool on a background thread. It sends a `user.message` that reads "While that runs, draft the release note." Once the deploy returns, the thread sends a `user.custom_tool_result`. The client never checks a call's permission outcome, so it suits only tools on `always_allow`, the default for a custom tool created through the API.

Her deploy is still a stand-in:

```python
def run_deploy(tool_input: dict[str, object]) -> str:
    time.sleep(2)
    if "branch" not in tool_input:
        raise ValueError("branch is required")
    return "Deployed to staging."
```

On the first run, the deploy outcome prints ahead of the draft. Two seconds is short enough that the stand-in can be done before the agent has written the note. Priya changes the call to `time.sleep(60)`, creates a new session and runs the program again, which gives the draft time to come first.

The printed messages usually hold both the draft and the deploy outcome, but the `claude-opus-5-6` agent phrases and orders them differently from one run to the next. Both of her runs close on the same line:

```text
Session idle: end_turn
```

The client prints that line on receiving a `session.status_idle` event whose stop reason type is `end_turn`, and it tells Priya that the turn has finished.